Transcripts in Claude Managed Agents (beta) remain stored until you remove them, since a session is a stateful resource. The product's status for zero data retention, abbreviated ZDR, is not eligible. A single carve-out exists, and it applies to self-hosted Managed Agents under the arrangement named Legacy ZDR.